**Linx Security and the Claude Compliance API**

Linx Security integrates with Anthropic's Claude Compliance API to govern access across human, non-human, and agent identities in Claude. The integration delivers visibility, risk detection, access reviews, and least-privilege enforcement. The Compliance API, on which security and compliance platforms build integrations for monitoring Claude activity, is available to Claude Enterprise plans and Claude Platform customers. A Linx Security setup guide explains the connection.